**Canonical tool names in Claude Code permission rules**

A canonical name is the name by which Claude Code recognizes a tool in a permission rule, such as `Bash`. These names are listed in the Claude Code tools reference. The label a tool displays in the session transcript is not a substitute: a deny rule that uses the transcript label in place of the canonical name isn't applied to that tool. Look the name up in the tools reference before writing the rule.